A training coordinator at a hotel chain has finished notes and a company slide template, and she needs a clean onboarding deck quickly. Lately she has also been turning the thinking setting up very high on harder requests.

According to Anthropic, Claude Sonnet 5.5 is faster and cheaper than Claude Opus 5.5 for well-scoped tasks that have a clear brief. Its examples are turning finished notes into a polished document and building a deck from a slide template, so her onboarding deck suits Sonnet 5.5.

Her harder requests are a different case. Effort is the setting under which higher levels think longer and cost more, and Anthropic says that at higher effort settings Sonnet 5.5's cost per task gets close to Opus 5.5's. Anthropic suggests that anyone pushing Sonnet to Extra high or Max effort consider switching to Opus 5.5.